**Q: My Claude Code hook blocks any Bash command containing "rm -rf". That should cover destructive deletes, shouldn't it?**

It doesn't. Anthropic's plugin-dev hook migration guide uses this very check as its example of a weak command hook (a hook that runs a shell script):

```bash
if [[ "$command" == *"rm -rf"* ]]; then
  echo "Dangerous command detected" >&2
  exit 2
fi
```

A hard-coded match like this catches only the exact "rm -rf" pattern. Variations such as `rm -fr` or `rm -r -f` get past it, and so do other dangerous commands such as `dd` and `mkfs`. The guide adds two further problems: the check has no context awareness, and writing it requires bash scripting knowledge. Its suggested replacement is a prompt hook, in which an LLM analyzes the command against criteria written in natural language.